**Advisor questions about the portfolio-rebalance-review skill**

The answers below describe what this skill, from Anthropic's Claude for Financial Advisors plugin, instructs Claude to do.

*I said nothing is connected. Why does Claude still look?*
The skill holds that advisors often don't remember what they connected. Claude looks for every system's tools before calling any of them unconnected, and words the outcome as what it found.

*Claude says my connector is switched off for this chat. What does that mean?*
The `ListConnectors` tool returned `connected: true` together with `enabledInChat: false`. The system is authenticated, and you can enable it in the chat. Claude reads `enabledInChat` rather than `connected`, and it treats a missing or `null` `connected` as unknown, not as disconnected.

*Can Claude remember which platform to use for a household?*
It can't write those settings, and it must never offer to save the choice or claim it has. Once you name the book of record, the system to use for that household, its reply opens with text for you to paste into Settings → General → Instructions for Claude: "For the [household] household, treat [system] as the book of record for portfolio holdings and performance. Don't ask me to choose again for this household." The offer comes before its first call to that platform.

*What if I mention another system halfway through?*
Claude asks before pulling from it. If a second system's figures get pulled anyway and conflict with the chosen system on something material, such as a balance or a drift percentage, you get a blocking question rather than a note.

*Why am I asked about outside accounts?*
Held-away accounts, such as a spouse's 401k or assets at another custodian, can be relevant to wash-sale coordination or overall allocation. No connector exists for them, so Claude requests those holdings manually.